Two freelance interface designers share an office. Tomás draws his screens in Figma, while Ingrid has years of files in Sketch. Both would like to use the design plugin from Anthropic's knowledge-work-plugins repository with their drawing software linked to it, and Ingrid suspects she is left out.

The relevant connector category is design tool, written `~~design tool` in plugin files as a placeholder for whichever such tool the user connects. The plugin includes the Figma MCP server for this category, so Tomás's tool comes pre-configured. Sketch, Adobe XD and Framer are listed as other options. Ingrid's tool is not among the included servers, but any MCP server in the category works, so connecting one for Sketch fills the same `~~design tool` slot that Figma fills for Tomás.